A research engineer tells his hosted agent to fix an uploaded script right where it sits, and the agent cannot save its changes there. He also wonders where the finished version should go so that he can collect it afterwards.

The directory layout of a Claude Managed Agents session, the container run where the agent works, answers both questions. Mounted files appear under `/mnt/session/uploads/<mount_path>`, and that location is read-only. Before editing, the agent has to copy them into a writable directory such as `/mnt/user` or `/tmp`. Anything he wants to retrieve later goes in `/mnt/session/outputs/`.

He can spell out the path in the task text that he sends to the agent:

```text
The tests in /mnt/session/uploads/test_calc.py are failing.
Copy both files into /mnt/user, iterate on calc.py until every
test passes, then write the final calc.py to
/mnt/session/outputs/calc.py.
```